`headers` in an MCP Inspector catalog entry is a flat object of HTTP headers for an SSE or Streamable HTTP server. The Inspector saves it in `mcp.json` exactly as written and does not move it to the secret store, so a credential placed in a header remains in the file. A second field, `metadata`, is a default `_meta` object merged into every outgoing request, and its values may be any JSON.

```json
{
  "type": "http",
  "url": "https://api.example.com/mcp",
  "headers": { "X-Tenant": "acme" },
  "metadata": { "retries": 2, "tags": ["a", "b"] }
}
```